# Quick Reference: Opening and Pinning Interactive Connectors from Claude's Navigation

An interactive connector is a connector that renders a live app inside Claude. A supported one can be opened from Claude's navigation without asking Claude first, and it can be pinned to the sidebar.

**Who has it.** All users on Claude, Cowork, Claude Desktop, and Claude for iOS/Android can use interactive connectors. Opening and pinning from the navigation, along with the side panel and full-site views, is rolling out on the web and in Claude Desktop to accounts with the new Claude experience. Claude Mobile doesn't have these features yet. The steps below apply if you see your library in the sidebar.

**Open**
- Open your library, and select "Artifacts" if you see tabs.
- Select the connector's tile.
- With no tile, click "New" in the top right, then "More templates" or "More," and select the connector.

Once the connector is open full page, work in it yourself or ask Claude about it in the box at the bottom.

**Pin**
- Hover over your library in the sidebar and click "+."
- Select "Pin to sidebar."

**Limits on pinning**
- Some Free accounts don't have the "+."
- Health and banking apps can't be pinned yet.
- Pins are saved per browser, so one added on the web doesn't appear in Claude Desktop.

**Why connectors look different.** Some interactive connectors can also open the tool's site in Claude, where you make changes yourself or ask Claude to make them. Each connector's developer decides which views and actions to support, so two connectors may not offer the same things.